Priya, a reserving actuary at an auto insurer, has a five-tab reserve workbook, last year's filing memo and a state filing due in two weeks. She has been trying to check formulas, repair cells and write the memo all in one sitting, and she keeps losing her place.

Claude Academy's reserve review workflow divides that job among three tools, in order. First comes a conversation with Claude in Claude Cowork, where Claude validates the formulas and compares the quarter with the prior period. Next, Priya opens the workbook and makes the fixes in Claude for Excel, the add-in that works in a sidebar beside the open file. Last, she opens the filing memo in Claude for Word and has the narrative drafted there. Both add-ins must be installed, and Priya still signs off on the reserves herself.